The Claude Team plan for scientists, which Anthropic offers to verified research groups at academic and nonprofit institutions, includes everything in Claude Team. The feature list covers shared projects, Claude Science, Code, Cowork, file creation, built-in plugins for research databases, single sign-on, and central billing and administration. The minimum purchase is 1 seat. Claude Science is described by Anthropic as a workbench for rigorous scientific research that runs analyses and searches databases.